Scope types in the Spend Limits API for Claude Enterprise name the level at which a spend limit applies. The known values are `user`, `seat_tier`, `rbac_group` and `organization`, but the list is an open set. Client code should handle the values it recognizes and fall through on anything else, so an unfamiliar type does not cause a failure.